Offering suggestions as a user types a prompt argument is done, in v2 of the Model Context Protocol (MCP) TypeScript SDK, by pairing the argument's schema with a function that maps the typed value to suggestions; `completable` from `@modelcontextprotocol/server` does the wrapping. The result sits in the prompt's `argsSchema`, a `z.object`, next to `title` and `description`. The handler returns `{ messages: [{ role: "user", content: { type: "text", text } }] }`, and the whole prompt is registered through `server.registerPrompt`.

```typescript
const TEAMS = ["engineering", "marketing", "sales"];

// In the config passed to server.registerPrompt:
argsSchema: z.object({
  team: completable(z.string().describe("Team name"), value => TEAMS.filter(team => team.startsWith(value)))
})
```